# Hooks around compaction in Claude Code

Compaction is the operation in which Claude Code summarizes a conversation. Two hook events surround it: `PreCompact` runs before the operation and `PostCompact` runs after it completes. A hook handler receives JSON describing the event, which arrives on stdin for command hooks.

## What PreCompact receives and returns

Along with the common input fields, such as `session_id`, `transcript_path`, `cwd` and `hook_event_name`, a PreCompact hook gets `trigger` and `custom_instructions`. When `trigger` is `manual`, `custom_instructions` carries whatever the user passed to `/compact`, or `null` if they passed nothing. When `trigger` is `auto`, the field is `null`.

A PreCompact hook can also shape the summary. If it exits 0 without blocking, Claude Code treats its stdout as instructions for the compaction summary. Each hook should print fewer than 10,000 characters, since Claude Code truncates anything longer at that cap and appends a marker.

## What PostCompact receives

Once compaction finishes, a PostCompact hook receives the common fields plus `trigger` and `compact_summary`, the conversation summary that the operation generated:

```json
{
  "session_id": "abc123",
  "transcript_path": "/Users/.../.claude/projects/.../00893aaf-19fa-41d2-8238-13269b9b3ca0.jsonl",
  "cwd": "/Users/...",
  "hook_event_name": "PostCompact",
  "trigger": "manual",
  "compact_summary": "Summary of the compacted conversation..."
}
```

PostCompact exists for reacting to the new compacted state, for example by logging the summary or updating external state. It has no decision control, and Claude Code discards the `systemMessage` and `continue` fields of its output.